**Q: I set Plugin sources to "Any source" in Claude for Government, yet members still can't install Claude Code plugins from most marketplaces. Isn't "any" supposed to mean any?**

Not by itself. Two switches in the Integrations category of the **Config** page narrow the **Any source** option of **Plugin sources**.

While **Let members add plugin marketplaces** is off, members install only from marketplaces that the **Approved plugin sources** list allows. That matches what your members are seeing.

While **Let members add their own plugins** is off, members cannot add their own marketplace from a file or folder on their machine.

Check both switches when **Any source** behaves more strictly than you expected.